**Legal Hold tag (Zoom Team Chat API)**

Legal Hold is a tag, meaning a named group of operations, in the Zoom Team Chat API. According to the Team Chat reference in the Zoom plugin (anthropics/knowledge-work-plugins), it holds six operations, and every one of them lives under `/chat/legalhold/matters`. Four act on legal hold matters themselves: list, add, update and delete. The remaining two list and download the files of a given matter.

```
GET    /chat/legalhold/matters
POST   /chat/legalhold/matters
PATCH  /chat/legalhold/matters/{matterId}
DELETE /chat/legalhold/matters/{matterId}
GET    /chat/legalhold/matters/{matterId}/files
GET    /chat/legalhold/matters/{matterId}/files/download
```